To find out which Plugins a Claude Tag Bundle currently holds, an organization sends a GET request to the Bundle's `plugins` path in Anthropic's beta organization API:

```
GET /v1/organizations/claude_tag/bundles/{bundle_id}/plugins
```

What comes back is the identifiers of the Plugins in that Bundle, with `{bundle_id}` selecting which Bundle is read. Anthropic's API reference calls this operation Get Bundle Plugins.